A header reading "INITIATING COVERAGE" must appear on the report's first page, and "Company Update" is explicitly ruled out. The same page needs a title focused on the investment thesis, a rating box, the research analyst's information and credentials, Figure 1 charting stock price performance, three or four investment bullets, and a table summarizing the financials. Together these make up the Investment Summary, described as the report's most important page by Task 5 (Report Assembly) of the initiating-coverage skill in anthropics/financial-services.